The NCR contract of Anthropic's claude-for-manufacturing plugin lists "how many parts" as one of four questions that a nonconformance report (NCR) must answer. It warns that the count is rarely just the one part somebody found. Its rule is conditional on the cause: if the cause could have affected the whole run, the whole run is suspect until proven otherwise.